**My Managed Agents vault credential failed validation and I'm digging through the Claude API types. What describes where it went wrong?**

Two object types in the beta Claude API for vaults describe details of a validation probe, which is the check run against a credential. `BetaManagedAgentsMCPProbe` describes the failing step of an MCP validation probe, so it is the type that identifies the step at which the probe failed. `BetaManagedAgentsRefreshHTTPResponse` is an HTTP response captured during a credential validation probe.

The second type is used, for example, in the `http_response` field of `BetaManagedAgentsRefreshObject`, the object reporting the outcome of a refresh-token exchange. There it holds the token endpoint's HTTP error response, populated only when that object's `status` is `failed`.